Away from his desk, Rafael wants to switch models and raise the effort level before a hard debugging step. In the terminal he would use a picker for the model and a slider for effort, and he doesn't know how to do the same from his phone.

His phone is connected through Remote Control, which drives a Claude Code session on his computer from the Claude mobile app or claude.ai/code. From mobile and web, `/model`, `/effort`, `/fast`, `/color`, and `/rename` work when the value is passed as an argument. For `/model` and `/effort`, the argument takes the place of the terminal picker or slider:

```text
/model sonnet
/effort high
```

One exception concerns `/fast on`. If the session runs in server mode or the Desktop app, he uses the **Fast mode** switch in the model menu at claude.ai/code instead.